The `error.type` field on a failed deployment run record in Claude Managed Agents (beta header `managed-agents-2026-04-01`) explains why session creation was rejected. A deployment run is the record written for every trigger attempt of a scheduled deployment. Error types include `environment_archived_error`, `agent_archived_error`, `vault_not_found_error`, `vault_archived_error`, `session_rate_limited_error` and `unknown_error`. This Python SDK loop prints the type for each failed run, given a `deployment` created earlier:

```python
for run in client.beta.deployment_runs.list(deployment_id=deployment.id, has_error=True):
    print(run.created_at, run.error.type, run.error.message)
```